**Q: How can I tell whether a new review agent is trustworthy before it touches anything?**

Run it in shadow mode, says Anthropic's article "The path to an AI-native SDLC". Grade the agent on your eval set (test cases defining correct results), let it assess live changes without taking action, and compare its output with your team's decisions. Rerun the eval set whenever you change a rule, a skill or the model. The article lays out three testing stages. By hand, you prompt each step until the agent catches your past bugs. In shadow, Claude reviews without acting until it misses nothing serious that your reviewers catch. Once automated, Claude reviews before you approve, and you pause if reverts rise.